**Help desk chat: "The page stopped asking me anything"**

**Ines:** I'm attesting to controls on the Security posture page in claude.ai. It used to ask a question and save my written answer. Now there's no box to type in.

**Help desk:** That saved answer is called the attestation's comment. If an organization cannot save comments, the page drops the box and asks for no answer. Did our data-handling settings change?

**Ines:** We moved to a HIPAA-ready Enterprise plan.

**Help desk:** That fits. Comments usually cannot be saved on that plan. The fields of your attestation, such as the control and its value, are still stored.

**Ines:** We also use customer-managed encryption keys. Shouldn't that bring the box back?

**Help desk:** No. A setting that blocks comments applies even alongside CMEK or zero data retention for Claude Code.

**Ines:** And the answers I wrote before the move? I can't find them.

**Help desk:** They're hidden, not gone. Anthropic still stores any comment saved before the settings applied. To protect one, the page usually refuses to save a new attestation to that control.

**Ines:** One of my older controls did refuse. Could I clear it and start fresh?

**Help desk:** Clearing would delete the hidden comment. Attesting again can delete it too, whenever the save goes through, and the refusal is only the usual behavior. If there's a chance you need what you wrote, contact our Anthropic account team before doing either.